The header `x-should-retry` takes priority in a Claude API SDK's decision to repeat a failed request. A value of `true` leads to a retry, and `false` prevents one. Only when the response lacks the header does the SDK apply its default rule, under which connection errors, timeouts, and the statuses 408, 409, 429, and 500 or above are retried. The Go SDK departs from this for some create methods, which it retries in fewer cases.